# Annotated listing: an invoice checker in Java

This program uses the Claude Java SDK and structured outputs, the Claude API feature under which the response follows a JSON schema you send. The schema is raw, meaning that it is assembled as JSON and doesn't come from a Java class.

```java
AnthropicClient client = AnthropicOkHttpClient.fromEnv();

Map<String, Object> properties = new LinkedHashMap<>();
properties.put("vendor", Map.of("type", "string"));
properties.put("paid", Map.of("type", "boolean"));

JsonOutputFormat.Schema schema = JsonOutputFormat.Schema.builder()          // A
    .putAdditionalProperty("type", JsonValue.from("object"))
    .putAdditionalProperty("properties", JsonValue.from(properties))
    .putAdditionalProperty("required", JsonValue.from(List.of("vendor", "paid")))
    .putAdditionalProperty("additionalProperties", JsonValue.from(false))
    .build();

MessageCreateParams createParams = MessageCreateParams.builder()
    .model(Model.CLAUDE_OPUS_5_6)
    .maxTokens(1024)
    .outputConfig(OutputConfig.builder()                                    // B
        .format(JsonOutputFormat.builder().schema(schema).build())
        .build())
    .addUserMessage("Summarize: Invoice from Northwind, settled on Monday.")
    .build();

String json = client.messages().create(createParams).content().stream()     // C
    .flatMap(contentBlock -> contentBlock.text().stream())
    .findFirst()
    .orElseThrow()
    .text();

JsonNode invoice = new ObjectMapper().readTree(json);                       // D
```

**A.** Every top-level schema keyword is added by its own `putAdditionalProperty` call, with the value wrapped in `JsonValue.from`. The builder method and the JSON Schema keyword `additionalProperties` have similar names, but they are different things. The keyword is one of four entries added here, and its value is `false`.

**B.** Two more builders surround the schema. `JsonOutputFormat` holds it, `OutputConfig` holds the format, and `outputConfig(...)` attaches the whole to the request.

**C.** The stream keeps only text blocks, takes the first, and throws if there is none. The final `.text()` yields the JSON as a string.

**D.** Jackson's `readTree` turns that string into a `JsonNode`.

Invoices with line items call for a deeper schema. `StructuredOutputsRawExample.java`, in the `anthropic-sdk-java` repository, goes further than this listing and builds a nested raw schema with arrays and descriptions.